The enrich-lead skill of the Apollo plugin has a fallback for when its enrichment call, `mcp__claude_ai_Apollo_MCP__apollo_people_match`, fails to match a person. It tells Claude to try `mcp__claude_ai_Apollo_MCP__apollo_mixed_people_api_search` with looser filters and to present the top 3 candidates. Claude then asks the user to pick one of them and runs the enrichment again on that choice.